Some skills in Claude for Financial Advisors need several systems read at the same time, for example email, the CRM and the portfolio system. Such a skill sends out one helper per source, and each dispatch brings back a single system's data as a filled field schema. The household must already be identified. In this Claude Cowork plugin, that helper is called source-extract.